Wei's team has measured where its work waits longest, picked a solution and recorded a baseline. Now he must prove the solution works. Step 3 of Anthropic's article "The path to an AI-native SDLC" is to fix the chosen bottleneck by applying the solution to one real change, using the team's own code and controls. At the end of the step, that change is in production and results can be compared to the baseline.

One option is a workshop where the team builds a feature together. The article advises starting preparations early, because some take longer than the workshop, and checking them together two days before. If Wei finds at that check that documents or test cases are missing, the advice is to change the use case, since there won't be time to create them during the workshop.